In the wage-hour-qa skill (employment-legal plugin, Anthropic's claude-for-legal repository), non-discretionary bonuses are treated as part of the FLSA regular rate, on the authority of 29 U.S.C. §207(e)(3) and 29 C.F.R. §778.211. The skill places productivity bonuses, attendance bonuses, commissions, shift differentials and contest awards in this category, along with most "bonuses" a reasonable employee would expect as a matter of course. To find how much such a bonus raises the regular rate per hour, the skill divides it by the total hours worked in the bonus period.